Does a patch with five edits count as five changes? The question comes up for a moving-company quote assistant on the Claude API, which forgets to ask about stairs. The fix touches the intake instructions, two examples, a tool description and the closing checklist.

In eval hill-climbing, where each round applies a change and reruns a fixed eval, this counts as one change. A change is one hypothesis about why cases fail, delivered in one patch and kept or reverted whole, however many places it edits. All five edits test the idea that the assistant was never told stairs matter. Adding an unrelated fix for date formatting would make it a bundle, which ordinary rounds do not allow. Only the breadth pass groups unrelated fixes, and it exists for gaps that are each too small to measure alone.